A quality lead at a hotel booking call center reviews agent calls the day after they happen. He needs to jump to the exact moment a guest complained and to tell the agent's words apart from the guest's. The Zoom plugin's `scribe` skill, which Claude uses as background reference for Zoom AI Services Scribe, names this kind of work among its scenarios: offline compliance or QA workflows that need timestamps, channel separation, and speaker hints. "Offline" matters here, since Scribe transcribes uploaded or stored media, and the skill sends live meeting media to the plugin's `rtms` skill. For after-the-fact review like his, the skill's workflow is to generate an HS256 JWT from Build-platform credentials, choose fast or batch mode, submit the request, and persist and post-process the transcript JSON.